# Code review: a streaming handler that trusts a quiet ending

This Python SDK handler streams a Claude Opus 5.5 reply from the Messages API and saves the text in `partial`. The `...` stands for the `model`, `max_tokens` and `messages` arguments.

```python
try:
    with client.messages.stream(...) as stream:
        for text in stream.text_stream:
            partial += text
except (anthropic.APIError, httpx2.TransportError):
    reply = resume(question, partial)
else:
    reply = partial
```

`resume` is the app's own helper. It sends the question and the saved text as two user messages, a method limited to text on Claude 4.6 and later models. (`httpx2` comes with SDK version 1.0 and later; earlier versions use `httpx`.)

**Finding 1: early endings go unnoticed.** A stream can stop short without raising anything, which leaves `stop_reason` as `None`. Define `class Interrupted(Exception)`, add it to the `except` tuple so all three exceptions reach the resume logic, and put this after the loop:

```python
final = stream.get_final_message()
if final.stop_reason is None:
    raise Interrupted("ended early")
```

**Finding 2: the `else` branch accepts every reply.** Any stop reason besides `"end_turn"` means the reply is incomplete. A `"refusal"` means Claude declined, so the text must be dropped and wiped from the user's screen:

```python
else:
    if final.stop_reason != "end_turn":
        print(f"\n[incomplete: {final.stop_reason}]")
    refused = final.stop_reason == "refusal"
    reply = "" if refused else partial
```

**Finding 3: `resume` needs the same check.** The second stream may not finish either. Inside the helper, read `stream.get_final_message().stop_reason` and raise an error unless it equals `"end_turn"`.

**Finding 4: `resume` receives no history.** It gets only the latest question and the saved text. In a longer chat, the new request has to include the conversation's earlier messages too.